Take a scheduled run on Claude Managed Agents (beta) that files tickets in another system and also compiles a dataset. Because it does both, the artifact decides: the run keeps an outcome, the rubric-graded goal set by `user.define_outcome`. Emailing or posting the dataset afterward would not change that. Remove the dataset so that the run only files, escalates or closes tickets, and the kickoff becomes `user.message`. Ordinary sessions follow the same rule.